A mobile developer filling in on backend duty would like to be walked through connecting an error-fixing agent, and she doesn't remember the names of her company's error-tracking projects.

The sentry-autofix quickstart in anthropics/claude-quickstarts has a guided setup:

```bash
cd managed-agents/sentry-autofix
./start.sh
```

`start.sh` installs or updates Sentry's Agent Plugin for Claude Code at project scope, which `.claude/settings.json` records. It then starts Claude with the walkthrough in `CLAUDE.md`. The plugin matters because it gives the setup conversation an authenticated Sentry MCP connection. Through it, Claude lists her organizations and projects so she can choose from them, and later finds the short ID of the demo issue. If Claude reports the plugin's `sentry` server as unauthenticated, she runs `/mcp` inside Claude Code and signs in.